The version boundary that avoids API version `2026-10-21` is different in Ruby and PHP. The newest Anthropic SDK sends that version by default, and on Amazon Bedrock (`bedrock-runtime`) it can trigger 400 errors from Claude models numbered 4.6 or lower. A Ruby Gemfile stays on the 1.x line of the `anthropic` gem:

```bash
# Gemfile
gem "anthropic", "~> 1.0"
gem "aws-sdk-bedrockruntime"
```

A PHP project stays below 1.0 of the Composer package `anthropic-ai/sdk`:

```bash
composer require "anthropic-ai/sdk:<1.0" aws/aws-sdk-php
```